**Q: How many Claude API calls does one customer message take when a tool is involved? I'm tracing the chatbot from Anthropic's customer support agent guide.**

Two. The first `messages.create` call returns a `tool_use` block, Claude's request to run a tool. The Python chatbot runs the tool, appends Claude's response and a `tool_result` message carrying the output, and calls again with the updated history. `system` and `tools` stay the same, since both calls go through one `generate_message` method that always passes `system=IDENTITY` and `tools=TOOLS`.

```python
follow_up_response = self.generate_message(
    messages=self.session_state.messages,
    max_tokens=2048,
)
```

The text of that follow-up response is what the customer receives, and it is stored in the history:

```python
self.session_state.messages.append(
    {"role": "assistant", "content": response_text}
)
return response_text
```